**Can I skip `effort_default` in a model entry? I'm trying to keep the settings for our self-hosted Claude Managed Agents server as short as possible, and I'd expect the new model to bring its own default.**

Set it. Any time you add a model entry, the setting that describes a model to your self-hosted server, give it an `effort_default` value. If you leave it out, the model can inherit the default effort level of an earlier model, so the default that your agents run with may be one that belongs to a different model. This matters most when you add the entry for a model that's newer than your server's release. Restart your servers afterward so that the changed setting takes effect.